**Q: Claude Duet gave me a figure for last month's sales. How do I know it's right before I repeat it in a meeting?**

Look at where the figure came from. Whenever Claude Duet (research preview), the proactive agent that runs on your Claude account, gives you a number or a summary, it names the email, file, or spreadsheet behind it. Open that item and compare it with what you were told. The same habit works for summaries: if Claude Duet condenses an email thread for you, open the email it points to and verify the details. Claude Duet can get things wrong during the research preview, including misreading a thread, so the check is worth doing.